# How to build, save and check a Slack GIF with slack-gif-creator

The `slack-gif-creator` skill in Anthropic's `anthropics/skills` repository organizes GIF making around `GIFBuilder`, a class in `core.gif_builder` that assembles frames and optimizes them for Slack. Its core workflow has three steps, with a size decision before them and a check available afterward.

**Choose the size first.** The skill recommends 128x128 for an emoji GIF and lists 480x480 for a message GIF. The code below uses the emoji size.

1. **Create the builder** with a width, a height and a frame rate.
2. **Generate frames in a loop.** Each frame is a PIL image made with `Image.new` and drawn on through `ImageDraw.Draw(frame)`. Pass it to `add_frame`, which takes one PIL Image. If the frames are already in a list, `add_frames(frames)` adds them together.
3. **Save with optimization.** `save()` accepts `num_colors`, `optimize_for_emoji` and `remove_duplicates`.

```python
from core.gif_builder import GIFBuilder
from PIL import Image, ImageDraw

builder = GIFBuilder(width=128, height=128, fps=10)

for i in range(12):
    frame = Image.new('RGB', (128, 128), (240, 248, 255))
    draw = ImageDraw.Draw(frame)
    # Draw your animation using PIL primitives
    builder.add_frame(frame)

builder.save('output.gif', num_colors=48, optimize_for_emoji=True)
```

A call that uses all three options looks like this:

```python
builder.save('out.gif', num_colors=48, optimize_for_emoji=True, remove_duplicates=True)
```

**Check the file.** To learn whether the saved GIF meets Slack requirements, import from `core.validators`. For a fast answer, call `is_slack_ready('my.gif')`. For detail, use `passes, info = validate_gif('my.gif', is_emoji=True, verbose=True)`.